**Slack's Search, Summaries and Recaps Compared**

Three of the Slack AI features that Claude models enhance deal with the same raw material, namely what people have written and shared in Slack, but they approach it differently. The descriptions below follow Anthropic's customer case study on Slack.

| Feature | What it covers | What the user gets |
|---|---|---|
| AI-Powered Search | All content: conversations, threads and files | Relevant information in response to a question asked in natural language |
| Instant Summaries | Channels and threads | A prompt conversation summary that highlights key decisions and action items, tailored to the user |
| AI-Generated Recaps | Discussions across channels | A concise overview of priority discussions, with important messages and unread mentions prioritized |

Search begins with a question. The user phrases it in ordinary language, and the study says the results locate relevant content clearly and rapidly. Of the three descriptions, this is the one that mentions files.

Summaries condense the conversation in a channel or thread. Their emphasis falls on what was decided and what needs doing, and the output is shaped for the person reading it.

Recaps look across channels and rank what they find. Important messages and mentions the user has not yet read are given priority, so the result is an overview of the discussions that matter most.

The study attaches one time figure to these features: the average user saved 97 minutes per week. That number belongs to summarization and recap features. Search is reported separately, in terms of clear and rapid results, with no time figure of its own.